`CacheReadInputTokens`, read together with `CacheCreationInputTokens`, is how Claude C# SDK code verifies prompt cache hits. Both fields belong to the `Usage` object on the response to a message request. Once a request carrying a `CacheControl` marker returns, print or inspect the two values to see what the prompt caching feature did for that call.

```csharp
Console.WriteLine(response.Usage.CacheReadInputTokens);
Console.WriteLine(response.Usage.CacheCreationInputTokens);
```